**I set `allowed_tools=["Read", "Glob", "Grep"]` in my Python Claude Agent SDK script so the agent can only ever use those three tools. That locks it down, right?**

No, that option doesn't restrict the agent. In the Claude Agent SDK, `allowed_tools` (Python) and `allowedTools` (TypeScript) pre-approve the tools that you list. With your setting, `Read`, `Glob` and `Grep` are approved in advance, but tools outside the list stay available to the agent. Read the list as "these tools are already approved" and not as "these are the only tools that exist". If your design depends on the agent having no access to other tools, this option alone won't give you that.